A QA engineer named Luca needs a mock response so he can test an admin screen without calling the live service. The screen shows a workspace's service accounts, and he does not want to guess field names.

The screen reads from the Claude API's beta List Service Account Workspace Members endpoint, `GET /v1/organizations/workspaces/{workspace_id}/service_accounts`. An example 200 response, with placeholder values, looks like this:

```json
{
  "data": [
    {
      "created_by_actor_id": "created_by_actor_id",
      "implicit": true,
      "service_account_id": "service_account_id",
      "type": "service_account_workspace_member",
      "workspace_id": "workspace_id",
      "workspace_role": "workspace_admin"
    }
  ],
  "next_page": "next_page"
}
```

The example entry has six fields: `created_by_actor_id`, the boolean `implicit`, `service_account_id`, `type` with the value `"service_account_workspace_member"`, `workspace_id` and `workspace_role`. Luca copies this shape into his fixture. The real call requires an `org:admin` OAuth access token rather than an Admin API key.